**The model whose retry gets no credit**

Budget for a full-price cache write on the fallback model when you retry a refusal from a model that has no fallback credit. On Claude Platform that describes Claude Haiku 5.5, for which no model is a permitted fallback. Server-side fallback is absent too: the API answers a `fallbacks` list with a 400 error, and `fallbacks: "default"` doesn't move the declined request to another model.